**What are the options for customizing the knowledge-work-plugins?**

Anthropic's README for the anthropics/knowledge-work-plugins repository, which hosts Anthropic's own role-based plugins for Claude Cowork and Claude Code, lists four. Swapping connectors means editing a plugin's `.mcp.json` file, where its tool connections live, so that it points at your tool stack. Adding company context means putting your terminology, org structure and processes into skill files, which hold the domain knowledge Claude draws on automatically. Adjusting workflows means changing skill instructions to match your team's real practice. Building new plugins means creating ones for roles and workflows that the collection hasn't covered yet.